**Why some PR links in Claude Code aren't rewritten**

After configuring Claude Code to link pull requests to an internal review tool, you may still see `#123` in one of Claude's messages untouched, a GitLab merge request that opens on GitLab, or a URL without `/pull/<number>` in it that looks the same as before. All three are normal. The redirect comes from the `prUrlTemplate` setting, and Claude Code applies that template solely to links it renders itself in the footer badge and tool-result summaries, skipping GitLab links and differently shaped URLs even there.